ClickHouse Cloud, the fully managed analytical database, lets its users build agents without code. A user writes instructions, adds skills and connects tools with MCP (Model Context Protocol). The resulting agents can be shared with the user's team, and that sharing takes place under the user's ClickHouse Cloud permissions.